**Omni Analytics and the Governed Semantic Model**

Omni Analytics appears in the Claude Marketplace, among its agents and products, as an AI analytics platform powered by Claude. The listing describes Omni as built on a governed semantic layer and says that everyone can ask data questions through Omni's governed semantic model and context.

The semantic model is the center of the product's design. It is where an organization's metrics and joins are defined, a join being the way two sets of data are linked together in a query. According to the listing, connecting to Omni brings the metrics, context and permissions that the organization's data team manages directly into Claude. In the listing's words, "Your Omni semantic model becomes Claude's knowledge of your data," and the stated purpose is to enable secure, governed and consistent analytics workflows across the organization.

Two of the benefits that the listing claims rest on this shared model. The first is reliability. The listing says users get reliable, consistent data answers because humans and agents alike can query, and build on top of, one governed and collaborative foundation of logic and context about the organization's data.

The second is agent efficiency. Without predefined logic, each query has to be compiled from scratch. The listing says that Claude instead reuses the metrics and joins already defined in the semantic model, and it presents this reuse as the way Omni increases agent efficiency.